**A pairing session: is the `anthropic` 1.x upgrade finished? (Python)**

Priya had edited her service for version 1.x of the `anthropic` Python SDK and asked Tomás whether she could merge.

**Tomás:** What does the environment actually have installed?

**Priya:** I assumed 1.x. How do I tell quickly?

**Tomás:** If 1.x is installed, this line proves that `anthropic` imports, that its HTTP dependency `httpx2` imports, and it prints the SDK version:

```bash
python -c "import anthropic, httpx2; print(anthropic.__version__)"
```

**Priya:** It prints a 1.x version. Next?

**Tomás:** Compile everything you touched. This has to pass:

```bash
python -m compileall -q src/
```

Then, since the project has `mypy` configured, run it. On 1.x nearly every call site you missed turns into a type error, so it catches leftovers very well. Your tests run without credentials, so run those too.

**Priya:** All clean. But when I repeat my original searches for old patterns over `src/`, I still get matches.

**Tomás:** Matches are allowed, provided each one has a reason you can write down. What are they?

**Priya:** One module imports `httpx` to call our inventory service.

**Tomás:** That use is unrelated to the SDK, so it stays.

**Priya:** A few names starting with `Raw`, and this call:

```python
client.beta.messages.parse(..., output_format=Order)
```

**Tomás:** `Raw*` names are an accepted reason, and so is that call, because passing a model class as `output_format=` to a helper method such as `parse` is still correct on 1.x. List each remaining match with its reason in the pull request. A match you cannot explain should be treated as unfinished work.